`%40` is the form in which to write an `@` that comes after the host in the server's `ANTHROPIC_BASE_URL`, its AWS endpoint, or a credential profile's `base_url`. Self-hosted Claude Managed Agents upgraded from 0.16.0 or earlier doesn't start if the literal character remains there. An `issuer_url` with an `@` after the host also stops the server but has a different fix: get an address without the character from your identity provider.